"Request requirements," part of the Claude Sonnet 5.6 migration guide, documents the settings that can make `claude-sonnet-5-6` return a 400 error. Its address is https://platform.claude.com/docs/en/models/sonnet-5-6/migration-guide#request-requirements. Three settings are offered as examples: forced tool use (making a tool call mandatory), prefill (writing the start of the model's reply) and sampling parameters (options that affect token selection). Because they are introduced as examples, the three should not be read as the complete list of settings that the model can reject.